**Q: We're moving our Zoom App from one server to several in production. Our OAuth tokens live in a session cookie today. I assume Redis is the usual step from here?**

That matches the guidance in the Zoom Apps SDK OAuth reference of the partner-built Zoom plugin, in Anthropic's knowledge-work-plugins repository. It pairs Redis with multi-instance production servers and reserves the session cookie for simple single-server apps. Two more token storage patterns appear in the same list. Firestore is the match for serverless apps on Firebase, and an encrypted database is the match for complex apps with user accounts.